Get Session (Amazon Bedrock), a beta Claude API endpoint, can be called with curl to retrieve a Managed Agents session on Amazon Bedrock. The command below reads the session identifier from `SESSION_ID`, the region from `AWS_REGION`, and the AWS credentials from `AWS_ACCESS_KEY_ID`, `AWS_SECRET_ACCESS_KEY` and `AWS_SESSION_TOKEN`.

```bash
curl https://bedrock.$AWS_REGION.amazonaws.com/anthropic/v1/sessions/$SESSION_ID \
    -H 'anthropic-version: 2026-10-21' \
    -H 'anthropic-beta: managed-agents-2026-04-01' \
    --aws-sigv4 "aws:amz:$AWS_REGION:bedrock" \
    --user "$AWS_ACCESS_KEY_ID:$AWS_SECRET_ACCESS_KEY" \
    -H "x-amz-security-token: $AWS_SESSION_TOKEN"
```